Client-side fallback is SDK middleware on Claude Platform that serves as one way to have another model take over a refused Claude API request. The middleware follows its own retry rules. Each SDK has its own documented names and options for it, and there are differences by language, so a developer should check the entry for the SDK language in use before configuring it.